A strategy associate at a mid-sized bank has been asked for a slide deck showing where a handful of rival lenders stand, how each one operates, and what that means for her firm. She wants a ready-made method for Claude rather than inventing a deck structure herself.

Anthropic's GitHub repository anthropics/financial-services holds one. The competitive-analysis skill belongs to the Market Researcher agent plugin, and its instructions sit at `plugins/agent-plugins/market-researcher/skills/competitive-analysis/SKILL.md`. The skill is a framework for building competitive landscape decks, and it covers four areas: market positioning, competitor deep-dives, comparative analysis and strategic synthesis. The repository's README warns that its agents draft analyst work product for review by a qualified professional and that nothing in it is investment, legal, tax or accounting advice, so her deck still needs human sign-off.